**One giant technical manual, queried all day. How would you handle it with Claude?**

*It's hundreds of pages of small print and tables.*

Two best practices for PDFs on the Claude API apply: split a large PDF into chunks when needed, and enable prompt caching for repeated analysis. Splitting matters because a request allows at most 600 pages, or 100 when its context window is under 1M tokens, and dense documents can fill the context window before reaching that limit. Large PDFs can fail early even through the Files API. For the all-day querying, add `"cache_control": {"type": "ephemeral"}` to the `document` block you keep asking about, which improves performance on repeated queries.